**Q: I want my Managed Agents session on Amazon Bedrock to grade its own work and retry a few times. Do I set that up with a rubric on a define-outcome event?**

On Amazon Bedrock that won't work, because outcomes are not supported there. A request that sends `user.define_outcome` fails with a 400 error, and when the error carries details, `error.details.error_code` is `feature_unsupported_on_platform`.

The event type is still part of the response schema of the beta List Events (Amazon Bedrock) endpoint, `GET /anthropic/v1/sessions/{session_id}/events`. In that schema, a stored `user.define_outcome` event has a `rubric`, either a file rubric or a text rubric, that tells how the outcome is graded. It also has `max_iterations`, the number of evaluate-then-revise cycles to go through before giving up. That field is null if the input event didn't set a value.